**Finding an old Claude API invoice in email**

Each time Anthropic charges an account for Claude API usage, the invoice is emailed to the registered billing email address without anyone having to request it. A person who needs an earlier invoice should therefore look in the inbox for that billing address. The quickest way to locate the message is a search on its subject line, which reads "Your receipt from Anthropic."